A ban on indefinite retention, a mandatory written information security program, separate verifiable parental consent for third-party disclosure tied to targeted advertising, and the treatment of biometric identifiers and government IDs as "personal information" are the major changes attributed to the 2025 COPPA Amendments. COPPA is the children's online privacy protection rule, found at 16 CFR Part 312. This summary, current as of May 2026, is given by the Privacy Currency Watch, a reference file in the privacy-legal plugin of Anthropic's claude-for-legal repository.